**Can I mix Ed25519 and ECDSA P-384 in MCP Registry domain login?**

*I assumed the Registry accepts a signature from either algorithm as long as my domain has some proof record. Wrong?*

Yes, that assumption is wrong. In domain-based authentication (DNS or HTTP) with the official MCP Registry, which is in preview, the login signs a timestamp, and the signature is checked against the proof record you published (`v=MCPv1; k=...; p=...`). An Ed25519 signature fails against a record declaring `k=ecdsap384`. The opposite pairing fails too: an `ecdsap384` signature against a `k=ed25519` record.

Set the `mcp-publisher` `--algorithm` flag to the value in `k=`. When a signature does not match, the Registry's error includes fingerprints of the published keys it tried, which helps you spot a stale record or a mismatched key.